For an agent to benefit from curated memory, its next session has to be created with the new store attached. In Claude Managed Agents, that store comes from a `completed` dream (a research-preview curation job), and its ID sits on the output whose `type` is `"memory_store"`. A Python application reads `memory_store_id` from that output, builds a resource entry with it, and passes the entry in `resources` to `client.beta.sessions.create`:

```python
output_store_id = next(
    output.memory_store_id for output in dream.outputs if output.type == "memory_store"
)
memory_resource = {"type": "memory_store", "memory_store_id": output_store_id}

session = client.beta.sessions.create(
    agent=agent_id,
    environment_id=environment_id,
    resources=[memory_resource],
)
```